**When does the evaluation of an outcome kick off in a session with async tools?**

It waits for one of two conditions: no script is open, or a stop ends the turn. Async tools in Claude Managed Agents let the agent keep working while its tool calls run, through scripts that it starts, and an outcome evaluation holds off as long as any of those scripts remains open and the turn continues.

Suppose the agent has written its final summary, but one script still has a call waiting for your approval. The evaluation doesn't begin at that summary. It waits until the script is no longer open, unless a stop ends the turn first.